**Q: What does the calculator's tool definition look like in the cookbook's tool evaluation example? How many inputs?**

It has one input, a required string named `expression`. The Claude Cookbook "Tool evaluation" notebook (September 10, 2025) defines the tool in Python like this:

```python
calculator_tool = {
    "name": "calculator",
    "description": "",
    "input_schema": {
        "type": "object",
        "properties": {
            "expression": {
                "type": "string",
                "description": "",
            }
        },
        "required": ["expression"],
    },
}
```

The `name` is `calculator`, matching the Python function that does the work. The `input_schema` describes the input as an object, lists `expression` under `properties` with type `string`, and repeats it under `required`. Both `description` fields are empty strings, which the notebook's code comments call unhelpful, so fill them in if you adapt this shape for a tool of your own.